**We run GitHub Enterprise Server. The Claude Approvals policy activity has two fields with "ghe" in the name; what's the difference?**

They describe two different things on the `claude_code_approvals_org_policy_updated` activity, which the Claude Compliance API feed (`GET /v1/compliance/activities`) records when an admin changes the Claude Approvals policy setting for one GitHub organization. `ghe_configuration_id` is the ID of the GitHub Enterprise Server configuration that the GitHub organization is on, and it is null for github.com. `repository_ghe_configuration_id` is the ID of the GitHub Enterprise Server configuration that the repository holding the policy is on. It is null for github.com, and also whenever `github_repository_id` is null, which is the case when the policy sits in the GitHub organization's own `claude-config`. Both fields are optional numbers.